**If the goal is speed, why does the Claude latency cookbook start from Opus? Which models does it even test?**

The November 2026 notebook "Latency Optimization on the Claude API" compares Opus 5.5, Sonnet 5.5, and Haiku 5.5, defined in Python as:

```python
OPUS, SONNET, HAIKU = "claude-opus-5-5", "claude-sonnet-5-5", "claude-haiku-5-5"
```

Its baseline is Opus 5.5 at that model's default medium effort. The reason is accuracy: Opus 5.5 gets most of the notebook's tasks right, and there is no point speeding up a configuration that can't do the work in the first place. The remaining levers then focus on bringing the baseline's latency down.